`notifications/cancelled`, typed as `CancelledNotification` in Model Context Protocol (MCP) version 2026-07-28, is sent by the client to indicate that it is cancelling a request it previously issued. It signals that the request's result will be unused, so any associated processing SHOULD cease. As a JSON-RPC notification, it expects no response. The server sends it in one case only: on stdio, to terminate a `subscriptions/listen` stream.